Devon is choosing which cloud his game studio's Claude Code requests should go to. His comparison sheet has blank cells for "shared with Anthropic?" and "retention?" beside Google Cloud's Agent Platform and Amazon Bedrock.

In Claude apps gateway these providers are upstreams, the destinations to which the gateway forwards prompts. Both answers depend on the model as well as the cloud:

- **Sharing:** on Google Cloud's Agent Platform, some Claude models require you to turn on sharing prompts and responses with Anthropic. This applies to some models, so Devon should check the ones he plans to offer.
- **Retention:** on both Agent Platform and Amazon Bedrock, Covered Models require at least 30 days of data retention by default. Claude Fable and Mythos models are examples of Covered Models.

His sheet works better with one row for each pairing of upstream and model than with one row per cloud.